Two outcomes can surprise an administrator who lets an app launch Claude Code while `disableSideloadFlags` is on. Plugins supplied through `--plugin-dir` are skipped whenever the app passes one of the permitted MCP servers. And where a `managed-mcp.json` file is deployed, the servers that the app sends with `--mcp-config` are refused even though their names are listed. Both behaviors belong to the managed setting `allowedMcpConfigFlagServers`, which needs Claude Code v2.1.359 or later.